**SEP-2260's case against unchanged SHOULD wording**

SEP-2260, created on 2026-02-16 as a Model Context Protocol (MCP) proposal, refused to keep the transport layer's ambiguous **SHOULD** language for two reasons. The wording blocks future transport implementations. It also leaves implementers unsure whether standalone server-initiated requests are supported, meaning `roots/list`, `sampling/createMessage` or `elicitation/create` requests sent without an originating client request. The accepted design prohibits those standalone requests and exempts the server's `ping`. Because SEP-2260 is a Final record that omits subsequent changes, the current MCP specification is the authority.